SEP-2596 (created 2026-04-17), the Model Context Protocol (MCP) feature lifecycle policy, has no reference implementation because it defines a process. The specification edits that apply the policy to the two existing informal deprecations, the HTTP+SSE transport and the `includeContext` values `"thisServer"` and `"allServers"`, were set to land directly in `draft/` when the SEP reached Final status.